A vending-machine restocking agent in Java, on `claude-sonnet-5-5`, lost its connection mid-stream. The piece that arrived ends with two requests to place supplier orders. Are they safe to execute?

With message threads (beta, header `message-threads-2026-08-12`), the SDK thread helper keeps the finished blocks and text of a dropped stream. The answer turns on how the request was set up.

Ordinarily, when the kept part ends in tool calls, the agent answers them in its next message.

If the request uses a strict tool or a JSON output format, the agent must not run those calls or continue the thread. It starts a new thread with a create request that omits the response and ends with its own last message. Because the helper can keep the response, check `thread.params()` first: if `messages` ends with that `assistant` message, remove it before creating the new thread.